# Step-up authorization in the Model Context Protocol

The Model Context Protocol (MCP) authorization specification, version 2026-07-28, defines an OAuth 2.1-based flow for HTTP-based transports. In it the MCP client obtains an access token from an authorization server and presents that token to a protected MCP server. A *scope* names a permission that the token carries, and a token sometimes carries too few of them.

A client can meet a scope-related error at two moments: during initial authorization, or later at runtime, where the error is `insufficient_scope`. In either case the client SHOULD ask for a new access token with a larger set of scopes, which is called *step-up authorization*, or deal with the error in another appropriate way.

How strong that expectation is depends on whom the client represents. A client that acts for a user SHOULD attempt step-up. A `client_credentials` client, which acts on its own behalf, MAY attempt step-up or MAY abort the request at once.

The flow has four steps:

1. **Parse the error information.** It comes from one of two places, the authorization server's response or the `WWW-Authenticate` header.
2. **Determine the required scopes.** The client computes the union of what it requested before and what the current challenge names. It MAY also consult the specification's Scope Selection Strategy, which gives guidance on choosing initial scopes.
3. **Initiate authorization or re-authorization** with the scope set from step 2.
4. **Retry the original request** with the new authorization, no more than a few times.

These rules target HTTP-based transports. Authorization as a whole is optional in MCP, and implementations on the STDIO transport SHOULD NOT follow this specification; they retrieve credentials from the environment instead.